**I'm writing client-side validation for the thinking budget field before calling Claude Haiku 4.5. What exact bounds should it check?**

For extended thinking (deprecated; thinking type `"enabled"`), validate `budget_tokens` against these bounds:

- The floor is 1,024 tokens in every case.
- Without interleaving, the budget must be strictly less than `max_tokens`.
- With interleaving, meaning thinking between tool calls through the `interleaved-thinking-2025-05-14` beta, the ceiling is the model's context window.

Anything outside the range returns a 400 error. Watch the comparison operator: with `max_tokens` at 4,096 and no interleaving, a budget of 4,095 is in range, while 4,096 is rejected. At the low end, 1,024 passes and 1,023 fails.